The Claude Code workspace, which has automatic rate limits, is not currently available on Claude Platform on AWS, and neither is the Claude Code Analytics API. Usage from Claude Code is still visible to organizations on that platform. It shows up in the general usage view, with no dedicated screen of its own.